The coding helper inside a payroll startup's Java backend keeps delivering functions with no tests. The developer wants to change its instructions, and his habit so far has been to create a brand-new helper and swap the stored ID everywhere.

With Claude Managed Agents (beta), he can update the existing agent, the persistent object that holds the model, system prompt and tools. In the Java SDK, the update call takes the agent ID as its first argument, and an `AgentUpdateParams` object that carries the agent's current version and the changed field:

```java
import com.anthropic.models.beta.agents.AgentUpdateParams;

var updatedAgent = client.beta().agents().update(agent.id(), AgentUpdateParams.builder()
    .version(agent.version())
    .system("You are a helpful coding agent. Always write tests.")
    .build());
```

Here `agent` is the object returned by `client.beta().agents().create(...)`. Because an agent is immutable per version, this change to the system prompt produces a new version.